# Worked example: measuring a prompt with the Claude API's Token Count endpoint

A developer wants to know how many input tokens a request to `claude-opus-5-5` will contain before creating the Message. The Claude API's Token Count endpoint, `POST /v1/messages/count_tokens`, answers that question without creating anything.

**Step 1: count a bare message.** The smallest useful call sends one user turn and a model ID:

```bash
curl https://api.anthropic.com/v1/messages/count_tokens \
    -H 'Content-Type: application/json' \
    -H 'anthropic-version: 2026-10-21' \
    -H "Authorization: Bearer $ANTHROPIC_API_KEY" \
    -d '{"messages": [{"content": "Hello, world", "role": "user"}], "model": "claude-opus-5-5"}'
```

The API key travels as a bearer token in the `Authorization` header.

**Step 2: add the rest of the request.** One body can hold `messages` and `model` alongside a `system` array of text blocks, a `thinking` setting and a `tools` list. The tool below has a `name` and an `input_schema`, the JSON schema for the tool's input:

```json
{
  "messages": [{"content": "Hello, world", "role": "user"}],
  "model": "claude-opus-5-5",
  "system": [{"type": "text", "text": "Today's date is 2024-06-01."}],
  "thinking": {"type": "adaptive"},
  "tools": [
    {
      "name": "name",
      "input_schema": {
        "type": "object",
        "properties": {"location": {"type": "string"}},
        "required": ["location"]
      }
    }
  ]
}
```

**Step 3: read the answer.** A successful call comes back with HTTP status 200 and a `MessageTokensCount` object. That object has a single numeric field, `input_tokens`, so a response has this shape:

```json
{"input_tokens": 2095}
```

The number is one total that covers the messages, the system prompt and the tools that were provided. There are no separate fields for each part, which means that the figure from step 2 already includes the tool definition and the system text.